**Q: Why would the ad-manager skill bring up lost leads when I only asked how much I'd save by turning a campaign off?**

That is a deliberate rule. The Change Playbook of the ad-manager skill, part of Anthropic's small-business plugin, tells Claude to state the expected loss alongside any saving. Its illustration is a pause that saves USD 1,400 and also stops roughly 12 leads a month. Both numbers belong in front of the owner before the decision is made. The playbook gives a practical reason: "An owner who only hears the saving will be angry in three weeks." The Net line of the approval block, the summary shown before each change, accordingly carries the monthly dollar change plus the expected effect on results.